**Get a Dream and archived dreams**

Get a Dream (`GET /v1/dreams/{dream_id}`) in the Claude API returns archived dreams as well as unarchived ones. A dream is an asynchronous job that reads a memory store and past sessions, then writes a reorganized version of the store. Archiving one does not stop it from being fetched by its ID, and the returned `BetaDream` object includes an `archived_at` field. The Dreams API is in research preview.